**PowerShell won't let me activate my environment while installing the Claude Agent SDK. What now?**

*I'm on Windows, using pip, and I get an execution policy error at the activation step. Did I do something wrong?*

The error means PowerShell is blocking the `Activate.ps1` script. The normal pip install of the Python Claude Agent SDK on Windows is:

```powershell
py -m venv .venv
.venv\Scripts\Activate.ps1
pip install claude-agent-sdk
```

If PowerShell blocks `Activate.ps1` with an execution policy error, run this command first and then activate again:

```powershell
Set-ExecutionPolicy -Scope Process RemoteSigned
```

Once the virtual environment is active, `pip install claude-agent-sdk` installs the package. The extra command is needed only when that execution policy error appears.